**Q: Are dynamic workflows CLI-only? I want to start one from Python with the Claude Agent SDK.**

You can launch one from Python, because the Agent SDK drives the Claude Code runtime. A dynamic workflow is a JavaScript script Claude writes to orchestrate subagents, and triggering it takes three steps. First, include `Workflow` in `allowed_tools`:

```python
ClaudeAgentOptions(
    cwd=str(WORKSPACE),
    model=MODEL,
    allowed_tools=["Read", "Write", "Edit", "Glob", "Grep", "Workflow"],
    permission_mode="acceptEdits",
    max_turns=40,
)
```

`WORKSPACE` and `MODEL` stand for your working directory and model. Second, ask for a workflow in the prompt, for example "Use a workflow to fact-check the draft investor update." Third, stream the run through `query()`, which carries the launch, progress events and completion. A background workflow yields one result for the launch turn and another for the final turn, so keep the latest.